**Q: I'm writing types for custom tools that come back in a Claude API compaction block's `tool_definition`. Which fields are optional?**

Under the Claude API's compact-2026-09-04 beta, a `tool_definition` in a `compaction` block's `tool_changes` can carry a custom tool definition as it was sent. Two fields are not optional: `name` and `input_schema`. The schema is a JSON schema with `type: "object"` and optional `properties` and `required`, and it defines the shape of the `input` that the model produces.

The optional fields are:

- `type`: `"custom"` or null
- `description`: string
- `allowed_callers`: array of `direct`, `code_execution_20250825`, `code_execution_20260120` or `code_execution_20260521`
- `defer_loading`: boolean
- `eager_input_streaming`: boolean or null
- `input_examples`: array of maps
- `strict`: boolean

The definition omits `cache_control` and goes back unchanged with the block.